Is the `ANTHROPIC_API_KEY` environment variable the only route to authenticating a Python application with the Claude API? It is the default place where the Anthropic Python SDK client looks for an API key, but the platform offers more than one authentication option. A developer comparing those options for a Python SDK project will find Workload Identity Federation on the list.